**What's the difference between `client_asserted` and `synthetic_marker` in Compliance API local session transcripts?**

They differ in where the message came from. Both are `provenance.type` values on messages in transcripts of sessions run on users' machines (Claude Enterprise).

`client_asserted` labels an assistant message that the client supplied as conversation history and that couldn't be matched to a captured response, so its authorship is unverified. `synthetic_marker` labels a record the endpoint generated itself, such as the stand-in for the system prompt.

Messages of either kind begin with a bracketed explanatory `text` block flagged `truncated: true`. The system prompt marker's block is:

```json
{
  "type": "text",
  "text": "[system prompt content not shown]",
  "truncated": true
}
```